When a profile in the Anthropic CLI (`ant`) was overridden by an environment variable, the note on stderr became more specific as of 2026-10-19, in version 1.43.0. It identified which profile was affected, which variable was responsible and how to fix the situation. The two variables that triggered the note were `ANTHROPIC_AUTH_TOKEN` and `ANTHROPIC_API_KEY`.